A shared realm, meaning one Keycloak realm used by several MCP servers, is unsafe for self-hosted Claude Managed Agents: one MCP server can get a token that another one accepts. The safe boundary is narrow. Each realm serves the agents of a single deployment and a single MCP server with one tenant, so a further MCP server or deployment requires a realm of its own. The deployment's operator supports this boundary by listing only that MCP server's full URL for the realm, with no other server under its path.